**My check for `max_uses_exceeded` misses some cases where the search cap was hit**

*I wrote the handler for basic web search on the Claude API, and we've since moved to dynamic filtering. Is one check enough?*

No, because the two ways of calling Claude's web search tool report the limit differently. The `max_uses` parameter caps the searches in a turn, and the outcome of going over depends on the caller.

With direct calls, the `web_search_tool_result` block for the extra search is an error carrying the code `max_uses_exceeded`. Your handler was built for this case.

With dynamic filtering, Claude calls web search from code execution so that code can filter the results first; this is the default on `web_search_20260209` and later. There, exceeding the limit makes the code execution run end with an error, so your handler should look for that as well.